So that research and writing settle disagreements identically, Claude applies the source priority defined in `00-research-standards.md` when it drafts an asset-comps analysis. A conflict is shown openly: both documents are linked and the text explains which figure is adopted. In the sample case, a press release gives 200 patients, ClinicalTrials.gov gives 180 enrolled, and the registry's 180 is used. This procedure comes from `asset-comps/references/04-writing-style.md`, the writing style guide in Anthropic's anthropics/life-sciences repository.